How much network access a Claude Tag session has is set by the cloud environment the session runs in. Admins choose that environment for a Slack channel, a workspace or the whole organization on the page's Advanced tab, in the setting named `Environment`. When one channel behaves differently from its siblings, check the workspace page and the Slack page too, since a channel without its own choice may be using an environment selected there.